**Two places to put the URLs that Claude should call**

Once an MCP tunnel in Claude Enterprise has a route to your OAuth authorization server, a route that needs no connector, Claude still has to be told which endpoint URLs to use. They can be entered in a setting on the MCP server's connector, so nobody edits the metadata documents. Or the documents themselves can name a hostname for browsers next to a Claude-only tunnel hostname. Set up one approach, not both. The first is Tunnel OAuth configuration and the second is split metadata.